**Where a Claude Code plugin's fields, paths, and directories are defined**

When building a Claude Code plugin, a developer may need to know which manifest fields exist, what rules apply to paths, or which directories a plugin uses. Path mistakes matter: a `skills` entry that points at a file, rather than at a directory containing `SKILL.md`, leaves the plugin loaded with its skills missing. The complete listing of fields, path rules, and directories is the plugin manifest reference. The manifest it describes is the file `plugin.json`, kept in the plugin's `.claude-plugin/` folder.